**Reading every page of an RBAC Role's permissions**

A role with more permissions than fit in one response is read from the Claude API in several requests, each carrying a cursor from the one before. A cursor is an opaque token that a client passes back as received. On the List RBAC Role Permissions endpoint, part of the role-based access control (RBAC) Roles API that only Claude Enterprise organizations can use, the response signals remaining results with the boolean `has_more` and supplies the cursor in `next_page`, a string or null. The follow-up request puts that value in the `page` query parameter. This response excerpt shows both fields:

```json
{
  "has_more": true,
  "next_page": "eyJjdXJzb3IiOiAicmJhY19yb2xlXzAxIn0"
}
```